The manager of a small bicycle repair shop already has a B12 website online, and he wants its design changed. He would rather describe the changes than work through the editing screens himself between customers.

The B12 plugin for Claude includes a skill for this job, B12 Website Editor, identified as `b12-website-editor`. It edits and improves a live B12 website using Claude's browser access in Claude Cowork, so the manager does this work in Claude Cowork.

With the skill, Claude operates the B12 editor directly. It can take screenshots, scroll, click, and type into the editor to apply design changes. The skill fits the shop's case because its site is already live on B12. Creating a new B12 website from a description is the job of the plugin's other skill, `website-generator`.